The AWS Startups Solution Architecture plugin, listed in the Claude marketplace, names two example problems in its description. The first is multi-tenant SaaS isolation, meaning keeping customers of a shared software service separated, enforced in IAM (AWS Identity and Access Management) rather than in application code. The second is running a judgment agent, such as an LLM reviewer, inside a CI (continuous integration) path.